An invoicing agent on the Claude API feels sluggish. Reading a trace, the developer finds model calls spent on reformatting dates, finding a tax code for a known region key, and adding up line items.

None of these steps needs a model. A format conversion, a lookup by key, or arithmetic that the application can do belongs in application code. The developer can convert the dates with ordinary code, read the tax code from a table, and compute the total directly.

Moving the steps shortens the wait because each removed call takes its time to first token with it, the delay before a call's output begins. In a multi-turn agent the number of calls is often the dominant latency term. Since the change alters the agent loop, it still gets checked on an eval of the invoicing task.